**Is there anything in the Claude marketplace for getting at our Celayix scheduling data?**

Yes. The Claude marketplace lists a plugin called Celayix, made by Celayix itself. It lets you query Celayix workforce management data directly from the LLM, meaning the large language model you are chatting with. The listing names seven kinds of data you can ask about: employees, shifts, customers, sites, services, time off and qualifications. So if your scheduling questions involve who is working which shifts, which sites and customers you serve, or what qualifications your staff hold, those are all areas the Celayix plugin is described as covering.